**Worked example: seeing one day's activity by chat project with Anthropic's analytics API**

Suppose an analyst wants to know how activity was spread across an organization's chat projects on one particular day. The question has two parts, a breakdown by project and a single day, and Anthropic's organization analytics API has an endpoint that matches both. It is called Get Chat Project Usage, and it returns per-project activity for a given day.

The analyst sends a `GET` request to this path:

```
/v1/organizations/analytics/apps/chat/projects
```

Read from left to right, the path begins with the version prefix `v1`, passes through `organizations` and `analytics`, and then narrows to `apps`, `chat` and `projects`. Anthropic documents the endpoint on its analytics page titled "Apps".

One response may not hold the whole day's results, because Get Chat Project Usage uses cursor-based pagination. With this style of paging, results come in pages, and a cursor, meaning a marker of position in the result set, tells the server where to continue. The analyst's script therefore keeps requesting pages until none remain, and only then treats the list of projects for that day as complete.